Her company's research group needed an experimental plugin catalog, so Sushila Danjuma gave that group its own Claude Code configuration listing only the new marketplace. The next day, researchers reported that the company's usual marketplace and its other organization-wide settings no longer applied to them.

Sushila was using server-managed settings, the policy set as JSON in the claude.ai admin console. On an Enterprise plan, an administrator can give each group a configuration of its own there. A group's configuration stands alone, however, and is not merged with the organization-wide configuration. To fix it, she edits the research group's configuration so it contains everything the group relies on: each setting, and each marketplace in `extraKnownMarketplaces`, the company marketplace along with the experimental one.